**Starting Claude Code before a session is assigned**

An application can keep a Claude Code process running that belongs to no session yet, then bind it to one later. The TypeScript Agent SDK offers this as an alpha feature from v0.3.282. You bind the process a single time with `claim()`, learn whether the claim was accepted through `claimed`, watch for its end through `exited`, and terminate it with `close()`. The handle extends `AsyncDisposable`. Calling `prewarm()` produces it, and its type is `SpareProcess`.